While debugging a Claude API integration, an engineer notices that the `anthropic-ratelimit-tokens-*` response headers hold a workspace's limit values and wants to know which workspace the request counted against. The answer is the workspace to which the request's credential, either an API key or an access token, resolved. Its ID can be read from the `anthropic-workspace-id` response header.